An IT administrator, Dana, reads logs from a client connected to a dozen Model Context Protocol (MCP) servers and cannot tell which software produced which reply. A colleague suggests recording the reported name and also using it to decide which servers to trust.

The first idea fits MCP 2026-07-28. The `"io.modelcontextprotocol/serverInfo"` key in a result's `_meta` identifies the server software with an `Implementation` object, in which `name` and `version` are required and other fields are optional. Servers SHOULD include it on every response unless specifically configured not to.

```json
{
  "_meta": {
    "io.modelcontextprotocol/serverInfo": { "name": "tickets", "version": "2.1.0" }
  }
}
```

The second idea does not fit. The value is self-reported and the protocol does not verify it. It is meant for display, logging and debugging. Clients SHOULD NOT change their behavior because of it and SHOULD NOT rely on it for security decisions.